**Six settings levels behind `enabled` and `environment_id`**

Six read-only attributes describe where a Slack channel's on/off setting or its environment setting originates: `default`, `slack_channel`, `slack_default`, `slack_grid_channel`, `slack_parent_channel` and `slack_workspace`. Each one stands for a settings level that a value can come from. The Anthropic Terraform provider uses this identical set twice in the `anthropic_beta_claude_tag_slack_channels` data source for these settings, once under `items.sources.enabled` and once under `items.sources.environment_id`.

```text
items.sources.environment_id.default
items.sources.environment_id.slack_channel
items.sources.environment_id.slack_default
items.sources.environment_id.slack_grid_channel
items.sources.environment_id.slack_parent_channel
items.sources.environment_id.slack_workspace
```